**Q: My Claude Managed Agents agent reads repository files, then uses an MCP server to create and modify things. Is `auto` fine on those write tools?**

Sometimes. In Claude Managed Agents (beta), `auto` lets the server evaluate each call, while `always_ask` holds it for your approval. When an agent reads repository files or MCP results and also holds MCP tools that write, put a writing tool on `always_ask` in either of two cases: you cannot undo the changes it makes, or text appearing in a tool result should not be sufficient to make it run. The second case matters because someone outside your team may have written that text. Whichever policy you pick, enable only the MCP tools the agent needs.